The agent and the session are separate objects in a Claude Managed Agents GitHub setup, and each owns its own settings. The agent, made with `client.beta.agents.create`, holds `model`, `mcp_servers` and `tools`. The session, made with `client.beta.sessions.create`, holds `environment_id`, `vault_ids` and the `resources` entry that mounts the repository. The link between them is the agent's ID, passed to the session as `agent`. These method and argument names are the same in the Python and TypeScript SDKs.